**How rules in `.claude/settings.local.json` anchor in Claude Code**

Rules in Claude Code's local settings file, `.claude/settings.local.json`, anchor at the session's primary working directory. They don't anchor at the repository root where Claude Code stores the file. The two directories are the same when a session starts at the repository root. In a worktree session, a shared rule like the one below matches the `src/` directory of that worktree:

```json
{
  "permissions": {
    "allow": [
      "Edit(/src/**)"
    ]
  }
}
```